According to a scoring script at a furniture retailer, the "Store leads" role in Claude Enterprise is the most restricted one, because the script counts rows and this role has just one: resource type `organization`, action `capability_access_all_ga`.

That row is a blanket grant, which the Admin API endpoint `GET /v1/organizations/rbac_roles/{rbac_role_id}/permissions` lists as a single row rather than expanding it. Two actions work this way:

- `capability_access_all` covers every product feature.
- `capability_access_all_ga` covers every stable product feature, meaning every feature not labeled beta or research preview.

The script must count such a row as everything its variant describes, beyond the features other rows name. It must not overcount either. A blanket grant excludes model access and the admin-panel permissions prefixed with `permission_`. It also excludes `inference_hooks_inspection`, which a custom role holds only through a row that names it.